**Prerequisites for Zoom RTMS**

Zoom RTMS (Realtime Media Streams), which streams live meeting media over WebSocket, has three prerequisites in the use-case page of the Zoom plugin from Anthropic's knowledge-work-plugins repository. The RTMS feature must be enabled on the app. The developer needs a webhook endpoint, which is where events such as `meeting.rtms_started` arrive. A WebSocket client is also required, for connecting to the stream.